**A prospect says Anthropic cleared them for the Cyber Verification Program. Can our other accounts ride on that once they sign?**

Sales is hoping it covers the whole platform.

**Answer:** It doesn't. Approval for an Anthropic program such as the [Cyber Verification Program](https://support.claude.com/en/articles/14604842) belongs to the end customer who was approved, not to your platform.

Signing this prospect does create a requirement for you. When an end customer uses an Anthropic program through your platform, their requests need a Claude Platform user profile. Create one for that customer and send its ID on each request you make for them. To see how their approval might apply through your platform, look into sending the end customer a link to the Verification Portal.